**Q: Quality Register row from `ncr-writeup` (Claude for Manufacturing): key, fields, status values?**

Each row describes one nonconformance report (NCR) and is keyed `<site>_<ncr_ref>`. It holds the status, a containment summary, the escape clock (the contractual window for notifying a customer that suspect parts reached them), the recurrence finding, and whether the previous fix held.

The `status` field depends on where the NCR stands. It is `blocked` when no requirement could be located for the finding. It is `awaiting_approval` until the quality owner approves the NCR, and then it becomes `open`. The skill builds the row according to the plugin's contract file `../../shared/contracts/quality-register-record.md`.